To connect an AI product to their own Rapid7 data, a user can turn to a plugin in the Claude marketplace on claude.com. According to that plugin's listing, the link to the data is made using the secure MCP gateway. The plugin is called Rapid7 Platform MCP, and it carries the tagline "The MCP for the Rapid7 platform".